**Can I mirror add-in deletions into my own copy?**

*When someone removes a Claude conversation in the Google Sheets add-in, I'd like my sync job to notice and flag it.*

The Compliance API gives you no signal for that. In the Claude add-ins for Google Docs, Google Sheets, and Google Slides, and in Claude for Microsoft 365 (Excel, PowerPoint, Word, and Outlook), deleting a conversation is purely a client-side action. These conversations surface as local sessions on the Claude Enterprise endpoint `GET /v1/compliance/apps/sessions/local`, and local session objects have no `deleted_at` field. The deleted conversation keeps appearing in the list until the retention period removes it, so a session's presence there tells you nothing about whether the user still has it in the add-in.